**Q: If I list our IT lead as the internal help contact in Claude, she effectively becomes the Primary Owner, right? Her details replace mine on the account page.**

No. The swap affects what members see, and ownership stays where it is. On Claude Team and Enterprise plans, setting an internal help contact doesn't change who the Primary Owner is, and it doesn't change anyone's role or permissions. You remain Primary Owner, and your IT lead keeps the role she had before.

What changes is Settings > Account: members see her email address, plus a name if you added one, as the person to ask about access, seats, and features your organization manages. Being listed there gives her no additional permissions in the organization.